Jorge, a tenant administrator, must stand up a Claude for Government organization for a new grants unit before anyone has been hired to lead it. He considers entering a colleague's address as a placeholder.

No placeholder is needed. Release 2026.11.12.1 of Claude for Government made **Primary Owner email** optional in the tenant portal's **Add organization**. Tenant administrators who leave it blank manage the new organization themselves.

Warnings about a shrinking balance still reach someone. Since the same release, low-credit emails for an organization with no Owner or Primary Owner go to the tenant's administrators. In that case the Compliance API's `spend_alert.delivered` activity carries `recipient_scope: tenant_admins`, so Jorge can see in the activity record who was notified.